**Gap analysis: taking interleaved thinking from the Claude API to Amazon Bedrock**

An agent that relies on interleaved thinking (Claude's reasoning between tool calls) can lose options when it changes platform. This analysis uses the Claude API as the baseline.

*Baseline.* Through either the Messages API or Managed Agents, the Claude API makes the feature available on Claude Opus 5.6, 5.5, 5, 4.8, 4.7 and 4.6; Claude Sonnet 5.6, 5.5, 5 and 4.6; Claude Haiku 5.5; Claude Fable 5.2, 5.1 and 5; and Claude Mythos 5.2, 5.1, 5 and Mythos Preview.

*Gap 1: the API.* Amazon Bedrock and Amazon Bedrock (bedrock-runtime) list interleaved thinking for the Messages API alone. Managed Agents is missing from both.

*No gap.* Ten baseline models carry over to either platform: Opus 5.5, 5, 4.8 and 4.7; Sonnet 5.5 and 5; Haiku 5.5; Fable 5.1 and 5; and Mythos 5.1.

*Gap 2: models that decide the platform.*

| Model | Amazon Bedrock | bedrock-runtime |
| --- | --- | --- |
| Opus 5.6, Opus 4.6 | Not listed | Available |
| Sonnet 5.6, Sonnet 4.6 | Not listed | Available |
| Fable 5.2, Mythos 5.2 | Not listed | Available |
| Mythos 5 | Available | Not listed |
| Mythos Preview | Not listed | Not listed |
| Opus 4.5 | Not listed | Beta |

The Claude Opus 4.5 beta works only with extended thinking, which is deprecated.

*Result.* Against the baseline, bedrock-runtime lacks two models, Mythos 5 and Mythos Preview, while plain Amazon Bedrock lacks seven.